**Plugin assets that turn out to be tiny placeholder files**

Noor, a game developer, installed a Claude Code plugin that ships large sample textures. When she opens them, she finds small stand-in files where the images should be, and she wonders whether the install broke.

The install worked as designed. The plugin's repository stores those files with Git LFS, which keeps pointers in the repository in place of the large content. Claude Code 2.1.274 (September 17, 2026) changed plugin and marketplace clones to leave Git LFS files as pointers instead of downloading them.

To get the real files, Noor opens the checkout, the folder that holds the cloned repository, and runs:

```bash
git lfs pull
```

The same step applies to a marketplace clone, since the change covered both plugins and marketplaces. Anyone publishing a plugin with LFS content should expect users on 2.1.274 or later to need this command.